**Prompt review: asking Claude for an investment memo**

A junior analyst sent a colleague this planned prompt for Claude, which had financial data connectors set up. The workflow uses capabilities available to Claude Enterprise customers, and connectors may require provider subscriptions or licenses.

> Write an investment memo on CloudBridge Technologies.

**Comment 1: only one of three essentials is present.** A memo request should state the company, the metrics that drive the investment decision, and the deliverable format. This one names the company and stops. Claude Academy's example prompt is a good pattern to copy. It assigns a platform to each data pull (Daloopa for revenue, margins and free cash flow, Kensho for competitors named in SEC filings), lists the analyses to run, and spells out the sections of the Word memo.

**Comment 2: plan a verification turn.** Claude can trace each number and claim back to where it came from. After the draft arrives, ask it to cite the exact source of every metric, including the platform name, the date pulled, and the filing or transcript. Pointing at particular items, such as the Q3 revenue number, is a reasonable way to phrase it.

**Comment 3: plan a valuation turn.** The price target needs visible support. Ask Claude to show the discounted cash flow (DCF) math step by step, covering revenue assumptions, margin projections, discount rate and terminal value. Then request a sensitivity table, which shows how the target price moves when growth rates or margins depart from the base case, for example by 5 percentage points.